"We'll tick one box now and widen it when the second screen ships," proposes a developer at a furniture-rental startup, who is building an admin panel for the company's Claude Enterprise organization. The panel authenticates with an Enterprise Admin API key, and the plan assumes that its permissions can be edited.

Scopes, the permissions that define what the key reaches, are fixed at creation in claude.ai. None can be added afterward. That is why creation starts with writing down every scope the program needs, including those for the second screen. If one is missed, calls to the endpoint that needs it fail with `403 Forbidden`, and the error message names the scopes that endpoint accepts, which tells the developer what was left out. The remedy is a replacement: create a new key with the full list, switch the panel to it, confirm that calls succeed, and delete the old key.